During maintenance at a hotel group, an administrator replaced the secret used by the service that screens Claude prompts. The developer swapped the value at the same moment, yet the service briefly rejected genuine calls.

With Inference hooks, a Claude Enterprise feature, rotating the signing secret is an immediate cutover. Requests signed with the previous secret can still arrive for about a minute afterward, plus anything already in flight. The AI security server, the HTTPS service that returns allow or deny verdicts, should accept signatures from both secrets during the switchover so those stragglers aren't rejected.

Suppose the server has its own Python function `verify(secret, headers, body)` that returns `True` for a valid signature. It can try both values:

```python
valid = verify(new_secret, headers, body) or verify(old_secret, headers, body)
```

The old secret is needed only during the switchover.